**Server-side Zoom events over a WebSocket**

The Zoom plugin in the anthropics/knowledge-work-plugins repository (under `partner-built/zoom-plugin`) includes a guide titled "Retrieve Meeting Details and Subscribe to Events." Its Pattern 2 pairs Zoom's REST API with a WebSocket, a persistent connection over which Zoom delivers events to a server as they occur. The pattern divides into work done once and work done at runtime.

The one-time work happens in the Zoom Marketplace portal. A developer creates a Server-to-Server (S2S) OAuth app and then configures a WebSocket Event Subscription, choosing events such as `meeting.started` and `meeting.ended`. The portal step ends with getting the subscription ID, which the running program needs in order to connect.

At runtime the guide lists three steps, and the first two are tied to skills in the plugin. First, the `zoom-rest-api` skill covers the call `GET /meetings/{meetingId}`, which returns the meeting's details. Second, the `zoom-websockets` skill covers connecting to `wss://ws.zoom.us/ws?subscriptionId=...` and authenticating with an S2S OAuth access token. Third, events arrive over the WebSocket, and the message handler filters them by meeting ID.

Two properties distinguish this design from webhooks, in which Zoom sends each event as an HTTP request to a URL that the developer provides. According to the guide, WebSockets have lower latency because the connection persists, while webhooks have higher latency because every event is a new HTTP request. The guide also states that the WebSocket approach exposes no endpoint, whereas webhooks require a public endpoint together with signature verification.